# Troubleshooting: three MCP Apps SDK errors when registering app tools

These errors come from the script of an MCP App view that uses the `@modelcontextprotocol/ext-apps` package (TypeScript or JavaScript). A view is one rendered instance of the app's UI in Claude, and an app tool is a tool registered there for Claude to call.

## `app.registerTool is not a function`

Your installed `@modelcontextprotocol/ext-apps` is older than 1.7.0. Upgrade the package, or set the `onlisttools` and `oncalltool` handlers, which register tools with your own JSON Schema.

## `Client does not support tool capability`

The full text ends with `(required for tools/call)` or `(required for tools/list)`. The SDK throws it on an `App` that declared no `tools` capability, in two situations: the first `app.registerTool` call comes after `connect()`, or the script sets `onlisttools` or `oncalltool`.

Either register the tool before `connect()`, or declare the capability as the second argument to the `App` constructor:

```ts
import { App } from "@modelcontextprotocol/ext-apps";

const app = new App(
  { name: "Shopping list", version: "1.0.0" },
  { tools: { listChanged: true } }
);
```

## `Schema (vendor: zod) does not implement Standard JSON Schema (~standard.jsonSchema)`

With version 2.x of `@modelcontextprotocol/ext-apps`, the view answers `tools/list` with this error if the schema was built with zod 4.1 or earlier. Look for it in the view's console at the **Verbose** level, on a line beginning with `Sending message`. Upgrading zod to 4.2 or later resolves it.